**Separating shared collections from personal ones**

Rafael leads IT at a design agency. He wants two lists: the plugin marketplaces the agency itself owns, and the ones individual staff members keep for themselves.

The optional `owner_type` argument of `anthropic_beta_plugin_marketplaces`, a data source in the Anthropic Terraform provider, makes that split. It accepts two values. `organization` selects the organization's plugin marketplaces, and `user` selects members' personal plugin marketplaces. Rafael declares the data source twice, once per value:

```hcl
data "anthropic_beta_plugin_marketplaces" "agency" {
  owner_type = "organization"
}

data "anthropic_beta_plugin_marketplaces" "personal" {
  owner_type = "user"
}
```

Each block returns its marketplaces in the read-only `items` list, so `data.anthropic_beta_plugin_marketplaces.personal.items` holds the staff's own. The provider is in public beta, and breaking changes may require him to update this configuration.